After reviewing drafts for four people she met at a trade event, a partnerships lead is ready to send and wonders how many confirmations stand in the way.

In the Common Room plugin's compose-outreach skill, one approval from the seller covers the contacts, the sequence, the sender and the final snippets. Claude then calls commonroom_enroll_in_sequence with contactIds and the edited messages. It also tells her that this sends real outreach on the sequence's schedule.

Her group of four named people fits within the skill's limit. For more than 10 contacts, or for a filter instead of names, compose-outreach hands off to the contact-actions skill. Had she asked to enroll fifteen attendees, or everyone matching some condition, the request would have gone there.